Load the saved position, request pages of up to 5,000 activities, store each page, and write the new position back only at the end. Those steps bring an integration up to date with what the Compliance API Activity Feed recorded since its last poll. A null `first_id` leaves the position untouched, and a false `has_more` stops the iteration.

```text
cursor = stored_cursor
loop:
  page = GET /v1/compliance/activities?before_id={cursor}&limit=5000
  store(page.data)
  if page.first_id is not null:
    cursor = page.first_id
  if not page.has_more: break
persist(cursor)
```

This pattern is called the catch-up loop.